Stopped or orphaned drafts in Adobe Journey Optimizer (AJO) can be surfaced by asking Claude, and so can channel configuration issues. Checking journey and campaign statuses and reviewing the orchestration portfolio are further uses. All four are claims made in the Claude marketplace listing for the Adobe Journey Optimizer plugin, which adds that the AJO MCP server has beta status.